Proposals in the Model Context Protocol (MCP) project come up for discussion and a vote on a two-week rhythm, at the meeting of the Core Maintainer group. A smaller proposal can be handled in the maintainers' shared Discord server when needed. Face-to-face meetings are a goal rather than a fixed rule: MCP's decision process asks Lead Maintainers, Core Maintainers and Maintainers to try to gather every three to six months.